**I tried auto-approving a Claude Code permission prompt with a hook that just exits 0, and the dialog still appears. What am I missing?**

An exit code alone doesn't approve anything. Claude Code runs `PermissionRequest` hooks right when it is about to ask you for permission, and to approve, your hook has to print a JSON decision to stdout. If that decision contains `"behavior": "allow"`, Claude Code answers the request for you. One extra condition applies to tools that require user interaction, `ExitPlanMode` being one of them: the allow decision must include `updatedInput` as well. Without that field, Claude Code disregards the allow and shows the prompt anyway. Scope the matcher tightly, since an empty or `.*` matcher approves every tool permission prompt.